**`mcp__cowork__propose_setting_change`**

`mcp__cowork__propose_setting_change` is the entry that administrators add to `disabledBuiltinTools` to stop Claude from proposing edits to a user's **Instructions for Claude** in Claude Desktop on third-party (3P). Without the entry, in Claude Desktop 20.10192.0 or later, users can ask Claude in a task or a chat to change that text. Claude presents the change on a card, and nothing is saved until the user clicks **Apply**. The feature isn't available in a HIPAA-ready organization on the Enterprise Admin Console.